A tool definition attached to a beta-endpoint request and one attached to a non-beta request come from separate Java packages in the Claude API SDK, and the class name prefix shows which is which. For a call through `client.beta().messages()`, the classes are named `BetaTool*` and are found in `com.anthropic.models.beta.messages`. For a call through `client.messages()`, they are named `Tool*`, with `ToolTextEditor20250728` and `ToolBash20250124` among them, and are found in `com.anthropic.models.messages`.

```java
// non-beta tool class, for client.messages()
import com.anthropic.models.messages.ToolTextEditor20250728;
```